Mei is about to push her Kotlin hobby project, a recipe chatbot, to a repository shared with two friends. Her Anthropic key is pasted as a string literal near the top of the main file.

For a Kotlin client of the Model Context Protocol (MCP), API keys and other secrets should be stored in `local.properties`, environment variables or a secret manager. `ANTHROPIC_API_KEY` in particular should be set through an environment variable and never hardcoded. The MCP Kotlin tutorial client reads it at startup like this:

```kotlin
val apiKey = System.getenv("ANTHROPIC_API_KEY")
require(!apiKey.isNullOrBlank()) { "ANTHROPIC_API_KEY environment variable is not set" }
```

For local development, the recommendation is a `.env` file paired with appropriate `.gitignore` rules. Mei removes the literal from her code and excludes the file from Git before committing:

```bash
echo ".env" >> .gitignore
```